`text_to_speech.convert` on the ElevenLabs Python client produces the sample input audio in the Claude Cookbook notebook "Low latency voice assistant with ElevenLabs". It speaks the text "Hello, Claude. " with the `eleven_v3` model in the `mp3_44100_128` output format, and the clip stands in for a user talking to the assistant. The call returns chunks, which the notebook writes into an in-memory `io.BytesIO()` buffer. `VOICE_ID` is the ID of an ElevenLabs voice chosen earlier.

```python
audio = elevenlabs_client.text_to_speech.convert(
    voice_id=VOICE_ID,
    output_format="mp3_44100_128",
    model_id="eleven_v3",
    text="Hello, Claude. ",
)
audio_data = io.BytesIO()
for chunk in audio:
    audio_data.write(chunk)
```